**How to add a Claude Code action step in anthropics/claude-agent-sdk-typescript**

The CLAUDE.md file of anthropics/claude-agent-sdk-typescript tells coding agents to preserve three protections whenever they add or edit a GitHub Actions workflow whose jobs call Claude: an egress-firewall runner, a network allow list and auto permission mode. The steps below cover auto permission mode and the file's general rules for workflows.

1. **Decide whether the step runs the Claude Code action.** It does if it has `uses: anthropics/claude-code-action`, or if it uses a local action with a `claude_args` input.

2. **Set the permission mode.** Every such step includes this flag in `claude_args`:

   ```
   --permission-mode auto
   ```

   In this mode, a tool call that needs permission and that the allowed tools do not cover runs only if Claude Code's safety review passes it.

3. **Limit the tools.** Allow only the tools the job needs. When editing a step that already has a `--disallowedTools` list, leave that list in place.

4. **Pick a model that is new enough.** Use `claude-opus-4-6` or a newer model. CLAUDE.md gives the reason: on a model older than `claude-opus-4-6`, Claude Code falls back to its default permission mode.

5. **Keep the workflow's `permissions:` block minimal.** The file asks this of each workflow.

6. **Keep sensitive values out of the logs.** Tokens and environment variables must never be printed in workflow logs.